**`POST /v1/vaults/{vault_id}`: Update a Vault**

`POST /v1/vaults/{vault_id}` is the Update a Vault endpoint of the Claude API, part of the Managed Agents beta. It modifies an existing vault, the object that stores credentials for agents to use during sessions. The endpoint has a single path parameter, `vault_id`, a string holding the unique identifier of the vault to update. With an example ID filled in, the request line reads:

```
POST /v1/vaults/vlt_011CZkZDLs7fYzm1hXNPeRjv
```